# How to keep one table of Claude Opus 5.5 identifiers for a multi-platform deployment

Claude Opus 5.5 is offered on seven platforms under three distinct model IDs. An application that runs on several of them can hold the mapping in one place. The Python keys below are the application's own labels; the values are the exact IDs.

**1. Record the ID for each platform.**

```python
OPUS_5_5_IDS = {
    "claude_api": "claude-opus-5-5",
    "microsoft_foundry": "claude-opus-5-5",
    "claude_platform_on_aws": "claude-opus-5-5",
    "google_cloud_google_managed": "claude-opus-5-5",
    "google_cloud_anthropic_managed": "claude-opus-5-5",
    "amazon_bedrock": "anthropic.claude-opus-5-5",
    "amazon_bedrock_runtime": "global.anthropic.claude-opus-5-5",
}
```

**2. Keep the three AWS-related rows apart.** Claude Platform on AWS takes the plain `claude-opus-5-5`. Amazon Bedrock adds the `anthropic.` prefix. Amazon Bedrock (bedrock-runtime) uses the longer `global.anthropic.` prefix. A single "aws" entry would be wrong for two of the three.

**3. Note that both Google Cloud rows match.** Claude Models on Google Cloud comes in a Google managed and an Anthropic managed form, and each uses `claude-opus-5-5`.

**4. Write the lifecycle beside the table.**

```python
OPUS_5_5_LIFECYCLE = {
    "status": "Active (legacy)",
    "released": "2026-09-22",
    "retires_no_sooner_than": "2027-09-22",
}
```

Claude Opus 5.5 came out on September 22, 2026. Its retirement will not come before September 22, 2027, which is the earliest date and not an announced end date.

**5. Plan for replacement.** "Active (legacy)" means that the model can still be used while a newer Opus model is current. That model is Claude Opus 5.6, and Anthropic advises considering migration to it. With the IDs centralized, that change begins in one file.